Claude's approaching-limit warning, such as "Approaching weekly limit," may still be on screen at the moment usage switches to usage credits, the pay-as-you-go option on paid plans. The lingering warning can look like a cutoff, but work continues. Once the next request goes through, the message changes to "Now using credits." This applies to paid plans that have usage credits enabled in Usage settings.